Writing in a guessed voice produces generic copy, which is the result a small business owner wants to escape. So when Claude has no writing sample whatsoever, it is instructed to state that plainly and request three emails. Short of Gmail or Microsoft 365 sent mail, usable evidence includes HubSpot's logged emails and notes, three pasted emails the owner liked, and the owner's website or other published writing, which counts as weaker yet still real. This guidance belongs to the outreach-composer skill of Anthropic's Small Business plugin.